**Sorting plugins by origin in a report**

An engineering manager's script collects each developer's Claude Code plugins into a spreadsheet, and she keeps a hand-made table noting which came from a marketplace and which came from elsewhere. The table is unnecessary, because the `id` field in `claude plugin list --json` already carries the origin after the `@` sign:

| How the plugin loads | `id` |
| :- | :- |
| Installed from a marketplace | `name@marketplace` |
| Session-only (`--plugin-dir` or `--plugin-url`) | `name@inline` |
| Found in a skills directory | `name@skills-dir` |
| Synced from claude.ai | `name@synced` |
| Built into Claude Code | `name@builtin` |

An entry such as `formatter@my-marketplace` is therefore a marketplace install, while `formatter@skills-dir` was found in a skills directory. Every object in the array has an `id`, so her script can split on `@` for each row.